**Decision guide: what a profile change will and will not do**

A student using the law-student plugin from Anthropic's claude-for-legal repository edits their study profile with `/law-student:customize`. The skill's instructions describe what several edits do to the plugin's other skills, which helps in choosing the right one.

**If you want study support for another course,** add it as a class. Three skills respond. `/outline-builder` scaffolds a new outline, `/flashcards` gains a subject bucket for it, and `/cold-call-prep` asks you for a seat and a topic whenever you invoke it for that class.

**If you want the rule explained before you are tested,** switch your learning style from Socratic to summary-first. Under the Socratic style, `/socratic-drill` asks you to answer first. After the switch it presents the rule and an example and then quizzes you on applying them.

**If you want more bar practice in a subject,** add it as a bar subject so that `/bar-prep-questions` puts it in rotation. Marking the subject weak makes that skill weight it higher.

**If you want the plugin to rewrite your drafts,** expect the request to be flagged. `/legal-writing` and `/irac-practice` carry a "no rewriting your writing" rule, and the `customize` skill calls that rule load-bearing because what those skills offer is structural feedback, not ghost-writing. When a user asks to turn it off, the skill tells Claude to treat the request as guardrail degradation and to confirm that the user understands the plugin will not write their work for them.